**Q: Claude Compliance API: which call gives me a project document's text?**

Use the endpoint named "Get project document content":

```
GET /v1/compliance/apps/projects/documents/{document_id}
```

It returns detailed information for the one project document that `{document_id}` identifies. The text itself arrives in the `content` field, a string, of the `DocumentRetrieveResponse` object. That object also carries the document's `id`, its `filename`, its `created_at` timestamp and a `user` field describing who created it. Leave `/metadata` off the end of the path, because that suffix selects a different Claude Compliance API endpoint that returns metadata only and omits the content body.